Some decisions depend on what is true right now, such as whether a meteor shower is coming up or what the latest developments in quantum computing are. For questions like these, a person chatting with Claude needs answers drawn from the internet as it stands today. The feature that provides this is web search, which adds real-time data to Claude's knowledge. It requires a supported model, for example Opus 5, Sonnet 4.6 or Haiku 4.5, and workspace-level enablement by an Owner or Primary Owner on Team or Enterprise accounts.